**`allowManagedPermissionRulesOnly`, `sandbox.filesystem.allowManagedReadPathsOnly`, and `autoMode`**

`allowManagedPermissionRulesOnly`, `sandbox.filesystem.allowManagedReadPathsOnly`, and Auto mode's deny rules (`autoMode`) are ignored by Claude Code when they appear in the JSON on the Enterprise Admin Console's **Claude Code** page. They need managed settings on the computer, kept beside the console. The console does have an **Auto mode rules** field on the **Capabilities** page, but it applies to tasks and Code sessions in Claude Desktop, not to Claude Code in the terminal or in VS Code.